**Q: I just finished a 7-point olympiad problem in one line. I suspect that means I misread it. Am I being paranoid?**

The suspicion is sound. Pattern 60 of the math-olympiad plugin's verifier_patterns.md, the "Easiest-interpretation trap", says that if your interpretation makes the problem a one-liner and the problem is worth 7 points, you have probably chosen the wrong reading. The question it tells you to ask is "under which reading is this a real problem?"

Once you have found that reading, solve it. The pattern says to solve the hard reading and to note the easy one only as a remark, so the one-line argument can stay in your write-up in that role but should not be the solution.